Letting every user-installed Claude Code mod run hooks on events such as `prompt.compose` or `settings.read` is possible by taking away the built-in guard altogether. This is a broad change: all the protection the guard gives against users' mods is gone, and options set on the guard stop having effect. An administrator makes it in managed settings by omitting `sec-default@builtin` from the `prependPlugins` list, which can simply be empty:

```json
{
  "prependPlugins": []
}
```